Event values `bash`, `file` and `stop` each appear once in an illustration of how hookify rules pair an event with a regular expression. The rule `warn-dangerous-rm` matches `rm\s+-rf` on the `bash` event, `warn-console-log` matches `console\.log\(` on the `file` event, and `check-tests` matches `.*` on the `stop` event. These three rows make up the sample output table in `/hookify:list`, the rule-listing command of the hookify plugin in Anthropic's claude-plugins-official repository.